**Q: I'm setting up the Claude Office add-in to run against our own Azure AI Foundry instead of Anthropic's API. What do I need to have ready, and do I have to list the models somewhere?**

The `/claude-for-msft-365-install:setup` wizard asks for two things up front on the Foundry path: an Azure AI Foundry resource with at least one Claude model deployed, and the resource's name. That name is the subdomain of the endpoint URL, so `https://contoso-foundry.services.ai.azure.com` gives `contoso-foundry`.

For the key, open the resource in the Azure Portal, go to **Keys and Endpoint**, and copy **KEY 1**. The wizard captures these values as `azure_resource_name` and `azure_api_key`.

You don't list models. The add-in auto-detects which Claude models are deployed in the resource, so no model config is needed.